**Our nightly jobs go through the Message Batches API, and we upload documents with the Files API. It's all the Claude API, so Access Transparency covers those too, right?**

No, neither one is covered. Access Transparency, which writes an `anthropic_access` activity when an Anthropic employee views covered content, follows the boundary of zero data retention (ZDR). Any API, feature or product that falls outside ZDR also falls outside Access Transparency.

The Files API and the Message Batches API are both in that excluded group, as are Anthropic-hosted stateful applications. Those three are examples and not the full list. To check another feature, look at the feature eligibility table in Anthropic's data retention guide and see whether it is marked ZDR eligible.